A startup founder is preparing for Monday's team meeting. She wants fresh numbers, a look at a report her cofounder saved, a new dashboard for the launch, and some sense of what individual users did in their sessions.

For a company on Mixpanel, the Mixpanel connector for Claude has seven tools in this area. Get-Query-Schema and Run-Query are the query tools. Get-Report is the one for reports. Dashboards have three tools, List-Dashboards, Get-Dashboard and Create-Dashboard, so making a new dashboard is covered along with listing and getting existing ones. Get-User-Replays-Data is the tool for user replays data, and analyzing session replays is among the uses that the connector's listing names. She gets these tools by adding the Mixpanel connector from the Claude marketplace on claude.com, using "Add to Claude."